**Q: I assumed the GitHub Action needs an API key, but I only have a Claude subscription. Also, a teammate says the installer never asked her about credentials. What's going on?**

An API key isn't required. During `/install-github-app`, Claude Code asks which credential the workflows should use: you either create a long-lived token with your Claude subscription or paste in an API key.

Your teammate's experience matches the exception. If Claude Code already has an API key, the question is skipped and that key is used.

By default, the credential is saved as a repository secret:

- `ANTHROPIC_API_KEY` for an API key
- `CLAUDE_CODE_OAUTH_TOKEN` for a subscription token

With your subscription token, expect the second name.